`INC-2008.md` is an incident thread stored in the anthropics/oncall-kit GitHub repository, at the path `test-fixtures/corpus/threads/INC-2008.md`. The On-Call Kit is Anthropic's reference implementation for putting Claude in a team's incident channel, and it is not maintained and does not accept contributions. The file's heading reads "INC-2008 — 2026-06-11 (FICTIONAL — test fixture)". That label means the responder named in the thread, Priya Shah, the date of 2026-06-11 and the outcome are all made up. The file belongs to a test-fixture corpus of incident threads and does not record a real incident.